**I started a Claude Managed Agents session for a customer and expected to see their user profile in the Console. Nothing shows up. Bug?**

Not a bug; two documented behaviors explain it. First, Claude Managed Agents sessions ignore user profile IDs. A user profile ID is the `uprof_` value that attributes Claude API traffic to one end customer, and it has no effect on a Managed Agents session.

Second, the Logs page in the Claude Console doesn't list Claude Managed Agents requests at all. It shows Messages API requests from the last 30 days, and it also leaves out batch, Claude Code and Claude Agent SDK requests. So the session's requests won't appear there, with or without an ID.